**Ticket thread: which tool and image size for our Claude Opus 4.8 smoke test?**

**Opened by Priya:** I want Claude Opus 4.8 to click through our storefront after each deploy, and also to check the desktop installer we ship. What does the model support, and how large can the images we send be?

**Reply from Tom:** Those are two kinds of work. The storefront check happens entirely inside webpages, which is what the browser use tool is for. Claude Opus 4.8 supports it as `browser_toolset_20260801`. The installer is not a webpage, so look at computer use for that one. On Claude Opus 4.8 it is available through the `computer_toolset_20260801` toolset and through the `computer_20251124` tool version.

**Priya:** And the image size for the installer runs?

**Tom:** Computer use on this model handles a range of resolutions, topping out at 2576px / 3.75MP. Stay at or under that maximum.

**Priya:** We deploy many times a day and finance watches this line closely.

**Tom:** Then trial the cheaper sizes. For workloads that are particularly cost-sensitive, 720p and 1366×768 cost less and still perform strongly. Neither of us should guess which suits the installer's screens, though. Run our own test at each size and compare. While you are at it, vary the effort setting, the parameter that trades capability for speed and lower cost, because it can also help tune how Claude Opus 4.8 behaves.

**Priya:** I'll try both sizes at a couple of effort levels and post the results here.